`sources.reply_mode` on a Claude Tag Slack channel object tells where the channel's reply mode comes from. A reply mode (`automatic`, `mention_only`, `always_awake` or `thread`) governs how Claude takes part in the channel. In the beta Claude Tag API, the source is the channel itself whenever the channel stores a mode. With `include_inherited=true`, which makes `settings` show what applies in the channel, a channel that has no stored mode reports the source `default`.